**Q: I thought the Claude add-in for Word could only read a contract and answer questions. Do I still have to make the clause changes by hand?**

Claude for Word can revise the contract language as well as answer questions about it. An example prompt is "Make the indemnification mutual and insert our standard fallback language." The add-in edits selected text while preserving surrounding styles, numbering, and formatting, and in tracked changes mode each edit appears as a revision to accept or reject in Word's review pane.

Review those tracked changes before you accept them, and verify that the new wording matches your firm's playbook and standard positions. Anthropic does not recommend Claude for Word for counterparty sends without human review, so someone should read the revised clause before it goes out.